`event_deltas` is the parameter on the Claude Managed Agents session event stream that lets the road trip planner quickstart render replies token by token. When replies arrive whole, its debugging guide names two possible causes. The org's streaming gate may be closed, and `event_deltas` is silently ignored in that case. Alternatively, an older SDK's stream parser drops the `event_start` / `event_delta` events because it does not recognize them. The fix is to confirm the org is enrolled in the Managed Agents update and to upgrade `@anthropic-ai/sdk`.